Looking up permissions by route on Claude Platform on AWS gives the following IAM actions for file writes, collection listings and model lookup:

| Route | IAM action |
| --- | --- |
| `POST /v1/files` | `CreateFile` |
| `DELETE /v1/files/{id}` | `DeleteFile` |
| `GET /v1/files` | `ListFiles` |
| `GET /v1/skills` | `ListSkills` |
| `GET /v1/models` | `ListModels` |
| `GET /v1/models/{id}` | `GetModel` |

Listing models and retrieving a single model are thus separate permissions, `ListModels` and `GetModel`.